The validation checklist for the account-intelligence breakout of Anthropic's Agent SDK workshop has five trials:

- A-2201 with the starting prompt should flag the executive sponsor risk.
- A-2201 with the prompt stripped to "summarize the account" should demonstrate the miss.
- A-3340 (Azurite Clinical Networks) is an obvious at-risk case and should be easy.
- A-1908 (Glasswick Content Works) should surface the expansion opportunity from INT-0876.
- "Review all four accounts, which needs attention first?" should rank A-2201 as highest priority despite its strong metrics.